**Q: I use hooks in Claude Code and run it in auto mode. What happens if Claude edits one of the scripts my hooks call?**

Claude Code 2.1.346 changed auto mode to check those edits. The change covers scripts that are run by two kinds of hooks you have set up: `PreToolUse` hooks and `PermissionRequest` hooks. When Claude edits a script that one of those hooks runs, auto mode now checks the edit.

For example, if your `PreToolUse` hook runs a script in your project and Claude modifies that file during an auto mode session, the modification falls under this check. The 2.1.346 changelog entry names only those two hook types.